**What do I put in the `thinking` parameter so the mid-loop reasoning is readable? Python SDK.**

Use adaptive thinking with `display` set to `"summarized"`:

```python
response = client.messages.create(
    model="claude-opus-5-6",
    max_tokens=16000,
    thinking={"type": "adaptive", "display": "summarized"},
    tools=tools,
    messages=messages,
)
```

Here `client` is `anthropic.Anthropic()`, and `tools` and `messages` are your own lists. The reasoning Claude does between tool calls is called interleaved thinking, and it arrives as thinking blocks. Read those blocks in every response of the loop, not only the first. When a request returns a tool result, the response from Claude Opus 5.6 can begin with thinking about that result. Send each response back whole, thinking blocks included, along with the next result.